**Two questions before measuring lost reasoning**

Which model does the code run, and where does it run? The model matters because only those with preserved thinking, for example Claude Opus 5.5 or Claude Mythos 5.1, compare replayed `thinking` blocks with their conversation. The host matters because Microsoft Foundry, Google Cloud Vertex AI, Amazon Bedrock, Claude Platform on AWS and the Claude API can't be assumed to behave alike. Where a platform offers the betas tied to the preserved-thinking check, the names are identical while the way it takes them differs.